An analytics vendor runs most of its pipelines on files that land in cloud storage, and it would like to handle Anthropic's flagged cases the same way. Anthropic can write Safety Cases to a bucket in the vendor's own cloud account as Safety Case files. They offer another way to read and respond to Safety Cases, alongside the Safety Cases API (beta, part of the Compliance API on Claude Platform).

The files use the API's field names, but the two sets of fields are not identical. `type` and `organization_id` appear in the API and are missing from the file. Three fields exist only in the file: `schema_version`, `transcripts[].object_key`, and `derived_data_object_keys`. A parser shared between both formats should therefore treat all five as optional, and API code shouldn't look for the file-only three.